**A line tagged `unrecognized_model` showed up in my Claude Code logs. Did my request get blocked?**

It wasn't blocked. Claude Code still sends the request, using the model ID exactly as you configured it. The line looks like this:

```text
[claude-code:unrecognized_model] {"model":"my-proxy-model","query_source":"sdk"}
```

Claude Code writes it when two things are true: your installed version doesn't recognize the model ID on the request, and no entry in the `modelOverrides` setting maps that ID to a model it does recognize.

If you upgraded recently and never saw this before, your configuration may be unchanged. Before v2.1.233, Claude Code wrote no line when it sent a request for a model ID it didn't recognize.